Before every agent run, the developer of a choir management app uploads a second, backup copy of the repertoire list, worried that the agent might overwrite the first one while tidying titles.

That precaution guards against something that Claude Managed Agents (beta) already rules out. Mounting a file means placing it in the session's sandbox, and what gets placed there is a read-only copy. The agent can read it but cannot modify the original uploaded file. One upload with the Python SDK on the Claude API is enough:

```python
file = client.files.upload(file=Path("repertoire.csv"))
session = client.beta.sessions.create(
    agent=agent.id,
    environment_id=environment.id,
    resources=[
        {"type": "file", "file_id": file.id, "mount_path": "/repertoire.csv"},
    ],
)
```

The session's copy receives a new `file_id` and does not count against storage limits. Tidied titles have to be written to a new path in the sandbox.